A museum's collection database holds thousands of objects, and Annika's listing tool tries to return all of them at once. She wants callers to fetch a modest batch and then move further down the list.

This is pagination, and the mcp-builder skill in anthropics/skills shows it in its Node/TypeScript MCP server guide. The guide covers v1 of `@modelcontextprotocol/sdk` and should be used only for projects already on v1. For tools that list resources, it defines two inputs in a Zod validation schema:

```typescript
const ListSchema = z.object({
  limit: z.number().int().min(1).max(100).default(20),
  offset: z.number().int().min(0).default(0)
});
```

`limit` is the maximum number of results to return: a whole number from 1 to 100, defaulting to 20. `offset` is the number of results to skip: a whole number of at least 0, defaulting to 0. A call with neither value returns up to the first 20 objects, and `offset` 20 starts after them.